`stop_reason` is the field that reveals a safety-classifier refusal in Claude batch processing, the asynchronous way to run many Messages API requests. The result for a declined request has the type `succeeded`, and the message inside it has `stop_reason` set to `refusal`.

```python
result.type == "succeeded" and result.message.stop_reason == "refusal"
```

That condition, written for the Anthropic Python SDK with `result` being one batch result, identifies such a request. Batches have no server-side fallback, so the developer has to collect the declined requests and send them to another model.